**If I let the Claude Code devcontainer feature install Node itself, I get 18.x, right? Which distros?**

Right. When the claude-code feature in Anthropic's anthropics/devcontainer-features repository installs Node.js on its own, it uses a compatible LTS (long-term support) version, namely Node.js 18.x. The feature installs the Claude Code CLI and requires Node.js and npm, and this automatic install is one way of supplying them.

As for distributions, the automatic installation works on Debian/Ubuntu, Alpine, Fedora, RHEL and CentOS. Keep in mind that the feature's notes label it best-effort: the feature attempts the install, and success is not promised.